On Claude Code v2.1.352 or earlier, a notice appears once in the terminal after auto mode is turned on, whether by you or by your organization. To skip it on those versions, put `"skipAutoPermissionPrompt": true` in user settings or managed settings; a repository has no way to set it on your behalf. From v2.1.353 onward the key does nothing. Leaving it in an existing settings file is fine, because Claude Code continues to accept it.